Microsoft Foundry offers preserved thinking in the Messages API, with a model list that depends on where Claude is hosted. The feature determines whether a model can use thinking blocks from earlier turns. Hosted on Anthropic, all nine supporting models have it: Claude Fable 5.2 and 5.1, Mythos 5.2 and 5.1, Opus 5.6 and 5.5, Sonnet 5.6 and 5.5, and Haiku 5.5. Hosted on Azure, only Claude Opus 5.5, Claude Sonnet 5.6, Claude Sonnet 5.5, and Claude Haiku 5.5 do.